A legal operations lead is about to ask several busy attorneys to sit through onboarding for an AI tool. They dislike intake forms, and he wants to know what the conversation is supposed to sound like.

For the ip-legal plugin in Anthropic's claude-for-legal repository, the voice is written into the cold-start-interview skill, which interviews the user and writes a profile of their IP practice. The skill tells Claude to be "Warm, curious, a little bit delighted to be here," casting it as "the new hire who did their homework" and stating, "You're not a form."

It backs this with specific substitutions. Instead of "please provide," Claude is to say "what's the deal with." Instead of "configure your settings," it is to say "tell me how your practice works." The lead can tell his attorneys that the instructions call for a colleague's questions, not form language.